**Q: We run a huge number of tasks and Sonnet gets pricey at our volume. If we drop to Haiku and let it consult Opus as an advisor, what do we give up and what do we save?**

Anthropic's evaluation, reported on April 9, 2026 alongside its BrowseComp results, gives one measure of the trade. Haiku 4.5 with an Opus 4.6 advisor trailed Sonnet 4.6 solo by 29% in score but cost 85% less per task. In this arrangement, which Anthropic calls the advisor strategy, Haiku runs the task and asks Opus for guidance when needed. The advisor does add cost relative to Haiku 4.5 alone, though the combined price is still a fraction of what Sonnet 4.6 costs. Anthropic considers the combination a strong option for high-volume tasks that require a balance of intelligence and cost.